A tenant's broker negotiated the main points of a retail deal months ago in a two-page letter. The signed lease is far longer, and his client now asks whether it matches what was agreed and whether anything new was added along the way.

CREparser Lease Abstraction, a connector in the Claude marketplace, does this comparison. It checks a letter of intent (LOI) or a term sheet, the short documents that set out deal terms before the full lease, against the signed lease. Its listing says that it flags two kinds of difference: every term that deviates, and every right or obligation the lease adds that the LOI never mentioned. The first kind answers whether agreed points changed, and the second answers whether the lease introduced something that the letter was silent on. The connector's tools include loi_validate and loi_show.